The tie rule is the fifth decision rule of a measured latency search, a comparison of many speed changes to a Claude workload on an eval. Configurations, which are combinations of model, effort and thinking, are tied when the search's test for a difference in seconds cannot separate them. The tie is settled in a fixed order: higher quality first, then lower cost, then fewer changes from the baseline, which is the current setup.